**Sequence: from finding a plugin to building the todo list**

The cowork-plugin-customizer skill, published in Anthropic's knowledge-work-plugins repository, orders the early work of adapting a plugin to an organization as follows.

**Before the phases.** Claude is told to locate the plugin's directory and read its files to learn the structure ahead of any change:

```
find mnt/.local-plugins mnt/.plugins -type d -name "*<plugin-name>*"
```

**Phase 0, Gather User Intent.** This step collects what the user wants, and it is skipped for generic plugin setup.

**Phase 1, Gather Context from Knowledge MCPs.** Knowledge MCPs are connections to company-internal information, and the skill lists three kinds to search:

1. Chat/Slack MCPs, for tool mentions, integrations and workflow discussions.
2. Document MCPs, for onboarding docs, tool guides and setup instructions.
3. Email MCPs, for license notifications, admin emails and setup invitations.

The goal is to learn, within the scope of the customization, which tools and services the organization uses, its processes and workflows, its team conventions such as naming, statuses and estimation scales, and configuration values such as workspace IDs, project names and team identifiers. The file `references/search-strategies.md` gives detailed query patterns by category.

**Phase 2, Create Todo List.** The list depends on the mode. Scoped customization, where the user named one part of the plugin, includes only items for that part. General customization, where the user wants broad changes, draws its items from the plugin files and the request. Generic plugin setup, for templates that still contain `~~`-prefixed placeholders, finds all of them and groups them by theme:

```
grep -rn '~~\w' /path/to/plugin --include='*.md' --include='*.json'
```